Vasara is a plugin listed in the Claude marketplace for searching case law and legislation across Lithuania and the EU. Its listing says that it gives Claude direct access to Lithuania's primary legal sources, and that the citations it supplies are ones Claude can verify. The marketplace page offers an "Add to Claude" link for the plugin.